**Comparison: Stopping the Intervention Versus Leaving the Study**

The NIH/FDA clinical trial protocol template bundled with the clinical-trial-protocol skill (`anthropics/healthcare` on GitHub) treats two events as distinct. A participant can stop receiving the study intervention, meaning the drug, biologic or device under test, and still remain in the study for follow-up, especially for safety and efficacy endpoints where applicable.

| | Stopping the intervention | Leaving the study |
|---|---|---|
| Template location | Section 7.1 | Section 7.2 |
| Core content | Criteria for discontinuing, such as halting rules, with any monitoring tests and associated clinical decision points | A list of reasons participation may be discontinued |
| Further detail | Reasons for temporary discontinuation (such as type and quantity of adverse events), with its length if applicable | Distinct criteria for participants and for cohorts, where appropriate |
| Also required | Data to collect at discontinuation, and approaches for restarting or rechallenging with the intervention | If both sets of criteria exist, separate lists and a clearly stated distinction |

One point in Section 7.2 covers both columns. Participants may voluntarily withdraw from the study or discontinue the study intervention at any time. Investigators should nonetheless seek to minimize participant discontinuation and withdrawal from the study, except for safety reasons.

On paperwork, the template asks authors to consider requiring separate documentation for intervention discontinuation and for participant discontinuation or withdrawal. It also says a dedicated page of the Case Report Form (CRF) should capture the date and the specific underlying reason for either event.